**Included and excluded criteria in a rubric proposal**

A rubric proposal for an eval of a Claude-powered app presents the criteria that outputs will be graded against. It should have two lists: the criteria being included, and the ones that were considered and left out, with a line explaining why. The second list lets the reviewer, usually the app's owner, pull a dropped criterion back in instead of wondering whether anyone thought of it.